**One person locked out of Claude, or nearly everyone?**

Counting the affected people tells an admin where to look after SCIM and SSO emails turn out to differ in Microsoft Entra ID. Suppose just two colleagues can't reach their Claude seats: open those individual user profiles in Entra. Suppose instead that almost every provisioned account shows the same difference in email format: that pattern signals a systemic attribute mapping problem, and the correction goes in the SCIM attribute mapping config. This reasoning holds for Claude Enterprise plans and Console organizations with SCIM provisioning.